`contact_group:write:group`, `contact_group:read:group`, `contact_group:update:group`, `contact_group:delete:group` and `contact_group:read:list_groups` are the scope stems for Zoom IM directory groups in Team Chat. According to the granular OAuth scopes reference in the Zoom plugin (Anthropic's knowledge-work-plugins repository), they cover creating a group, retrieving one, updating one, deleting one and listing groups, in that order. None of them is listed on its own. Each is completed with either `:admin` or `:master`, so the create scope is written as `contact_group:write:group:admin` or `contact_group:write:group:master`.